**Zero usage, or data that hasn't arrived?**

A day missing from Claude usage results can mean either. For older dates, a zero belongs in the gap, but for recent dates the data might still be on its way, so no zero should be written. This choice arises when the legacy daily report is rebuilt on the Usage and Cost Analytics API (beta), collecting rows under their `starting_at`. The request repeats the old `group_by[]`, pages with `limit=1000`, sorts days with `order_by=time&order=asc`, and asks for `time_bucket_width=1d`.